**A rotation duty that comes with running the issuer**

Publishing signing keys before they are used keeps token exchanges from failing while Anthropic's key cache refreshes. Teams on a managed identity provider usually get this for free, since such providers typically do it on their own. Anyone operating the issuer behind Claude Platform's Workload Identity Federation needs to verify it in their own rotation policy. Issuers in that category include a Kubernetes cluster you manage yourself, a SPIRE OIDC discovery provider, and an Okta custom authorization server that has a rotation schedule configured.